**Google sign-in inside Claude's editing pane**

The editing pane, where Claude shows a Google Docs, Sheets, or Slides file beside the chat, needs its own Google session to display the file. The connector is what lets Claude change the file, and it does not supply that session. When Claude asks for a Google sign-in in the pane, the user should sign in with the same Google account they connected to Claude.